**A 400 after moving a thinking request to a newer model**

Code that sets a thinking budget for Opus 4.6 or Sonnet 4.6 relies on a parameter that is only deprecated there. Pointing the same Claude API request at Opus 4.7 or later, Sonnet 5 or later, or Fable or Mythos 5, 5.1 or 5.2 produces a 400, because those models have dropped the parameter. The field responsible is `budget_tokens`, and the replacement is `thinking: { type: "adaptive" }`.